**Claude as an employee product and Claude as an API: who controls the spend**

Anthropic's August 2026 cost guide says the cost controls available to an organization depend on how it runs Claude. Most large customers, by Anthropic's account, run it both ways.

| | Product for employees | API behind applications |
|---|---|---|
| Offering | Claude Enterprise | Claude Platform |
| Controls sit with | The admin | The engineers who build on it |
| Dividing usage | Access gating by group and custom role | Workspaces in the Claude Console |
| Reporting | Usage analytics and the Analytics API | A separate line per workspace in cost and usage reporting |

**The admin's side.** Access gating decides which groups and custom roles can use products such as Claude Code and Claude Cowork, which avoids an all-at-once switch. Anthropic recommends beginning with a single team, observing results, and widening access one department at a time. Usage analytics then break spend down by person, team, and model, and data exports closely match invoices so that usage can be reconciled with a bill. The Analytics API carries the same data to business intelligence tools, finance systems, and internal dashboards, where Claude spend can be weighed alongside other costs.

**The engineer's side.** Workspaces separate API usage by product, team, or environment. Engineers also have cost levers on the requests themselves. Prompt caching is one of them: it stores content reused across requests so the model does not reprocess it every time. Anthropic recommends turning it on when every call carries the same reference material. A cache hit costs a fraction of the normal input rate, and the exact price differs by model.